**Q: A colleague told me the review phase in mcp-builder is nothing more than checking that the code compiles. True?**

That's incomplete. Phase 3 (Review and Test) of Anthropic's mcp-builder skill, which guides Claude in building MCP (Model Context Protocol) servers, has two steps, and building and testing is the second. The first step is a code quality review, in which Claude checks the server for four things:

- no duplicated code, following the DRY principle
- consistent error handling
- full type coverage
- clear tool descriptions

Compilation or syntax checks and testing with MCP Inspector follow in the "Build and Test" step. The skill points to its language-specific guides for detailed testing approaches and quality checklists.